**History mirroring: the steps for each yielded stream**

History mirroring means copying each turn of the beta streaming tool runner (Claude API, Python SDK) into your own list so that a new runner can resume. The order is fixed: read the final message, append it as the assistant turn, inspect `stop_reason`, and stop unless it is `tool_use` or `pause_turn`. A continuing turn then gets the `tool_result` user turn from `generate_tool_call_response()`, skipped when `None`, as for a paused turn.

```python
for stream in runner:
    message = stream.get_final_message()
    history.append({"role": "assistant", "content": message.content})
    if message.stop_reason not in ("tool_use", "pause_turn"):
        break
    result = runner.generate_tool_call_response()
    if result is not None:
        history.append(result)
```